Running knockout searches through Claude, or having Claude read one's own trademark portfolios, clients and deadlines, requires signing in with a GleanMark account, and what is available stays within the user's plan. No account is needed for public research into the U.S. trademark record. This split between public and signed-in use is how the GleanMark plugin in the Claude marketplace describes its access.